# Questions about Claude Code's `/config` entries for global config keys

**Why does `/config` look different from one terminal to the next?**
Several entries backed by `~/.claude.json` appear only under certain conditions.

**Where is the diff setting?**
**Diff tool** is listed only while Claude Code is connected to a VS Code or JetBrains IDE. It maps to `diffTool`, which places the diff of an `Edit` or `Write` change awaiting approval either in the IDE's diff viewer (`"auto"`, the default) or in the terminal (`"terminal"`).

**When do I see Auto-install IDE extension?**
That label, for `autoInstallIdeExtension`, shows up when you run Claude Code inside a VS Code or JetBrains terminal.

**What does Copy on select depend on?**
It appears while fullscreen rendering is on. The key is `copyOnSelect`, `true` by default, and it sends mouse-selected text to the clipboard in fullscreen rendering or agent view. With `false`, the clipboard stays as it was and a keyboard shortcut does the copying.

**Why is Open agents view by default missing?**
Agent view is turned off. Otherwise the entry controls `defaultToAgentsView`, which defaults to `false` and, when `true`, has `claude` without arguments open agent view instead of a new conversation.

**A value changed although I never opened `/config`. How?**
Other prompts write these keys too. Choosing **Always copy full response** in the `/copy` picker sets `copyFullResponse` to `true`, shown as **Skip the /copy picker**. Turning Chrome on by default from `/chrome`, or answering the "Claude in Chrome extension detected" dialog, sets `claudeInChromeDefaultEnabled`, shown as **Claude in Chrome enabled by default**.